**Product spec: help text for a "Connect your Claude account" screen**

This screen belongs to a dashboard that imports Claude usage data. The user picks one option, and the screen shows the matching help text.

**Option: Claude Console organization.** "We read your data through the Usage and Cost Analytics API (beta). Provide an Admin API key (`sk-ant-admin01-...`) or another Admin API credential."

**Option: Claude Enterprise (claude.ai).** "We use the Usage and Cost Analytics API (beta) here too. Provide an Analytics API key."

*Rationale for these two:* the callable APIs and their keys vary with the Claude product. Of the three usage and cost APIs, the Usage and Cost Analytics API is the one that both products can call, so the dashboard needs one integration and two credential types.

**Option: individual Claude Console account.** "The Admin API needs an organization. Set one up on the Organization settings page of the Claude Console, `platform.claude.com/settings/organization`, and then return to this screen."

**Option: Claude Platform on AWS.** "Reports for this platform come from the Usage and Cost Analytics API, which is used instead of the legacy Usage and Cost API."

**Option: Claude Models on Google Cloud (Anthropic managed), legacy usage import.** "Don't paste an Admin API key. The legacy Usage and Cost API's usage endpoint is called through the organization-level base URL with Google Cloud credentials. The only predefined IAM role that allows the call is `roles/claude.admin`."

*Implementation note:* on Google Cloud, the usage endpoint is the only Usage and Cost API endpoint available, so the legacy import must not offer a cost option.